Failures in your tool can be passed to Claude's script so that the script gets the chance to deal with them. This applies to programmatic tool calling, in which code in the Claude API's code execution container (`code_execution_20260120` or newer) invokes your tools. Write a message that describes what went wrong and return it where the data would have gone:

```json
{"type": "tool_result", "tool_use_id": "toolu_abc123", "content": "Error: Query timeout - table lock exceeded 30 seconds"}
```

The container for the message is the regular `tool_result` block, with the error string as its `content`.